A survey-analysis product has an agent that writes a script to label thousands of free-text answers, and the script would call Claude for each one. The sandbox is locked to a short host list, and the developer intends to hand the agent an API key.

In Claude Managed Agents (beta), that locked mode is `limited` networking. Code there can call the Claude API only if the environment's `allowed_hosts` lets it reach `api.anthropic.com`:

```json
{
  "type": "limited",
  "allowed_hosts": ["api.anthropic.com"]
}
```

Reaching the host does not guarantee success. The API rejects some of these calls, depending on what the call does and which organization owns its key; before December 14, 2026, it rejects fewer of them.

The plan for the key has to change. In any environment, whatever its networking mode, the agent should not be given a Claude API key or access token, even through a vault, where other credentials are kept.